If an application keeps using its old API key after Workload Identity Federation has been configured for the Anthropic SDK, check the environment for leftover credentials. The SDK takes the first credential it finds in a fixed order, and key or token variables come ahead of federation. An assignment to an empty string can also hold a place in that order, so unused credential variables should be removed with `unset`. The two that override federation are `ANTHROPIC_API_KEY` and `ANTHROPIC_AUTH_TOKEN`.

```bash
# Can still occupy the slot
export ANTHROPIC_API_KEY=""

# Removes the variable
unset ANTHROPIC_API_KEY
```